# Worked example: an official plugin's rows in Claude Code telemetry

Claude Code's built-in `telemetry` mod records analytics rows for built-in plugins and for installed plugins that the host holds as official. An official plugin's rows go under its own name. Take an imagined official plugin with the id `Deploy-Helper@acme`, in the form `<plugin>@<marketplace>`.

**Deriving `<name>`.** The mod takes the first half of the id, lowercases it, joins its words of letters and digits with one `_`, and cuts the result at 48 characters. A first half with no such words becomes `unnamed`. Here the name is `deploy_helper`.

**Logging an event.**

```js
$.telemetry.log({ event: 'run', props: { dryRun: true } })
```

`log` queues a row called `tengu_plugin_<event>`. An official plugin's event is sent as a built-in's `<name>__<event>` is, which gives `tengu_plugin_deploy_helper__run`.

**Marking a feature.**

```js
$.telemetry.mark({ feature: 'rollout', kind: 'bad', reason: 'no_target' })
```

`mark` produces `tengu_feature_<kind>`, here `tengu_feature_bad`, and the feature is marked as `plugin_<name>__<feature>`, here `plugin_deploy_helper__rollout`. The `kind` is one of `ok`, `sad` or `bad`. A `reason` must accompany `sad` and `bad`, and an `ok` mark that carries one is refused.

Both rows carry the plugin's id as `pluginId`.

**What would be refused.** An event already named `tengu_…` is rejected. So is a property under a name the CLI reserves, in any case, although under some of those names only a Choice is refused (a Choice is a string named together with the list it is chosen from). A Choice that names a model is rejected too. The refusal names the key that was sent.

The id belongs to the copy that made the call, so a second plugin with the same name is served, or refused, as itself.